**Minimum capture list for a workflow demonstration**

The recording guidance in "Best practices for computer and browser use with Claude", published by Anthropic on May 13, 2026, names four things to capture at minimum: click events, keyboard input, navigation changes, and a screenshot at each action. A workflow demonstration is a recording of a person performing a task, which is later given to Claude as context when it carries out the same workflow. The article's recommendations apply to the Claude 4.6 family (Opus 4.6, Sonnet 4.6, Haiku 4.5) and to Claude Opus 4.7.